**Q: Once I've approved the component list in /plugin-dev:create-plugin, can Claude skip ahead to writing files?**

The command forbids that. Phase 3, Detailed Design & Clarifying Questions, carries the warning "CRITICAL: This is one of the most important phases. DO NOT SKIP." In this phase of the plugin-dev workflow, Claude is told to go through each planned component and identify its underspecified aspects. It then presents all its questions to you in organized sections, one section per component type, and waits for your answers before proceeding to implementation. The phase ends with a detailed specification for each component of the Claude Code plugin.